The `cold-call-prep` skill in Anthropic's claude-for-legal Law Student plugin gives Claude two follow-ups tied to other study tools. If prep surfaces a weak spot in the subject, not just in the one case, Claude is to follow with `/law-student:socratic-drill [subject]`. If the case's rule is one the student should memorize, Claude is to offer to add it to the flashcard deck.